Two safeguards are claimed for one Claude marketplace plugin that lets Claude handle files on a user's computer. Before anything risky happens, the user is asked, and any change that gets made can be undone. Both statements are the listing's own, and they accompany its description of the file work as safe. The plugin in question is Desktop Steward, which operates through the free Desktop Steward app.